**`otlp_endpoint`**

`otlp_endpoint` is a Claude Office add-in manifest key that routes the add-in's OpenTelemetry traces to a collector the customer operates. Its value is the collector's base HTTPS URL; the add-in appends `/v1/traces` and posts OTLP/HTTP. gRPC isn't supported, because the add-in runs in a browser WebView. If the key is left unset, no custom collector is configured.